`ImageContent` is the Model Context Protocol (MCP) block type for an image in a tool result. The Python "Build an MCP client" tutorial (MCP Python SDK 2.4.0 or higher) converts it to a base64 image block for Anthropic's Messages API, copying `mime_type` into `media_type` and `data` into `data`. The conversion happens only when the MIME type is one that the Messages API accepts: `image/jpeg`, `image/png`, `image/gif` or `image/webp`.

```python
SUPPORTED_IMAGE_TYPES = {"image/jpeg", "image/png", "image/gif", "image/webp"}

if isinstance(block, ImageContent) and block.mime_type in SUPPORTED_IMAGE_TYPES:
    content.append(
        {
            "type": "image",
            "source": {"type": "base64", "media_type": block.mime_type, "data": block.data},
        }
    )
```